Two arguments are enough to declare an OpenTelemetry destination with the Anthropic Terraform provider: where to send the data and which workspaces to cover.

```terraform
resource "anthropic_telemetry_destination" "example_telemetry_destination" {
  endpoint_url = "https://gateway.example.com"
  workspaces   = { all = {} }
}
```

The URL shown is a placeholder for a real collector address. Four further arguments may be added but are not required: `headers_wo`, `headers_wo_version`, `traces`, and `display_name`, which gives the destination a readable label between 1 and 255 characters long. Together these make up the inputs of `anthropic_telemetry_destination`.